**Q: I'm confused. My TypeScript Agent SDK session's init message shows a tool called `Task`, but a colleague says the tool is named `Agent`. Which of us is right?**

You're both looking at the same tool. The built-in tool that launches a new agent to handle complex, multi-step tasks autonomously is named `Agent`, and `Task` is its previous name.

The old name survives in two places. First, `Task` is still accepted as an alias, provided the tool is available to the session. Second, the `tools` array in the `SDKSystemMessage` init message lists the tool as `Task` for backward compatibility. So if your code inspects that array to check whether the `Agent` tool is present, it should look for `Task`.